**Check the ruler before measuring**

Recalculating an eval's headline score from the raw per-case results, and showing that the mechanism to be tuned is really wired in, are jobs for before round one of improving a Claude-powered app. Skip them and every later round may be optimizing against a wrongly aggregated number or a component that is not connected, so the apparent gains belong to an artifact and nothing useful ships. Starting the hill-climbing loop without these two proofs is called climbing on an untrustworthy eval.